The **Workspace** dropdown in the Claude Console's app integration form sets which workspace is billed for an app's Claude usage under App Attest. An app integration is the registration used by the `.appAttest` mode of Claude for Foundation Models, the beta Swift package. It belongs to exactly one workspace, and that assignment is fixed once made. Check the workspace's settings first, because App Attest doesn't work where Anthropic Human Review is turned off.